**Prompt review: asking Claude for a first-draft deck**

An artifact is work that Claude builds beside the chat, such as a Claude Slides deck. This review looks at one request for a deck and how to strengthen it.

Original request:

> Make some slides about Q3.

**It gives Claude nothing to build from.** Claude can draw on the conversation so far, on attached files (meeting notes, a report, a photo of a whiteboard), on skills, and on connected tools such as a drive, calendar or team chat. Attach the Q3 report or name the tool that holds the numbers.

**It names no audience or purpose.** Claude produces a better first version when it knows who will use the deck and for what.

**It shows no example.** Attach a deck, doc or screenshot you like, and say which quality to borrow.

Revised request, with the report and a sample deck attached:

> Make a six-slide Claude Slides deck from this report for my leadership team. They will use it to set next quarter's budget. Match the structure of this deck, not its colors.

Two kinds of context can live outside the prompt. The first is the organization's design system, meaning its colors, type and components. Once the organization has set that up in Claude, decks and designs come out on brand. The second is house style: tone, layout habits and words to avoid. Writing those preferences into a skill teaches them to Claude once, so later artifact requests don't have to repeat them.